Tracking Field is a group of five Zoom Meeting API endpoints in the granular OAuth scopes reference shipped with the Zoom plugin in anthropics/knowledge-work-plugins. The reference lists only `:admin` and `:master` scopes for the group. The base names are `tracking_field:read:tracking_field` to get a field, `tracking_field:read:list_tracking_fields` to list fields, `tracking_field:write:tracking_field` to create, `tracking_field:update:tracking_field` to update and `tracking_field:delete:tracking_field` to delete, and each one is written with one of the two suffixes.